**Q: We're planning our roadmap and my lead asked whether the Claude for Foundation Models Swift package is stable. Can we treat its API as final?**

Not yet. Claude for Foundation Models, which makes Claude usable through Apple's Foundation Models framework, is in beta on the Claude API. It targets the framework's server-side language model API, which Apple introduced in the OS 27 betas, and APIs might change during the beta. The surrounding requirements are in beta too: Xcode 27, plus iOS 27, macOS 27, visionOS 27, or watchOS 27. Leave room in the plan for adjusting your code if the APIs change while the beta runs.